If someone may have gained access to a host, a cluster, or an Owner's account, a Claude Enterprise research preview MCP tunnel with a **Beta token** or the banner "Use connect tokens for this tunnel" needs two stages of work. First, an Owner revokes all active Tunnels API keys. Next comes a broader procedure that already contains the step of checking every tunnel: the steps for responding to a compromised MCP tunnel.